A platform engineer named Farid logs every refused request with the same line: "forbidden". When a lookup of a Slack attachment fails, the log gives his team nothing to go on.

His service calls Get Bundle Target, the beta Claude Tag endpoint of the Claude API that retrieves one Bundle Target (a Bundle attached to one Slack channel or workspace) at `GET /v1/organizations/claude_tag/bundles/{bundle_id}/targets/{target_id}`. Four specific errors from this endpoint share HTTP status 403:

- `api_key_scope_missing`
- `claude_tag_writes_not_enabled`
- `compliance_configuration_restricted`
- `organization_level_scoped_api_key_required`

Farid can tell them apart by logging `error.details.error_code` from the response body. His handler should also keep a default path, because the endpoint, like any method, can return the general HTTP errors as well.